**Q: I'm deploying many issue-triage agents in TypeScript. What does a config look like that lets them all reuse one cached system prompt?**

With the TypeScript Claude Agent SDK (`@anthropic-ai/claude-agent-sdk` v0.2.98 or later), give every agent the `claude_code` preset, the same `append` block, and `excludeDynamicSections: true`:

```typescript
import { query } from "@anthropic-ai/claude-agent-sdk";

for await (const message of query({
  prompt: "Triage the open issues in this repo",
  options: {
    systemPrompt: {
      type: "preset",
      preset: "claude_code",
      append: "You operate Acme's internal triage workflow. Label issues by component and severity.",
      excludeDynamicSections: true
    }
  }
})) {
  // ...
}
```

`append` adds your instructions after the preset, and `excludeDynamicSections` shifts per-user context, such as the auto memory location, into the first user message. The system prompt is then the same across the fleet. Claude may follow its auto memory guidance less consistently as a result.